Sixty architecture firms use a building-code lookup product, and its developer hoped a single call listing their records would reveal which ones Anthropic has accepted. The list came back without that information.

On the Claude API, those records are user profiles, one per end customer, and the list call leaves out the approval status for zero data retention (ZDR). The status is returned when a profile is retrieved by its ID, so sixty firms take sixty calls. In the Python SDK, with the IDs stored in `profile_ids`:

```python
import anthropic

client = anthropic.Anthropic()

for profile_id in profile_ids:
    profile = client.user_profiles.retrieve(profile_id)
    print(profile.programs)
```

Within each response, the value to read is at `programs.efs.features.data_retention_exemption.status`, and `active` marks an approved firm. These calls should carry no beta whose name starts with `user-profiles-`, as some of those omit the status.